A homemade rollback checklist at a boat-charter booking site was written a year ago and says nothing about the version now installed. The operator needs to know where release-specific steps are kept.

For self-hosted Claude Managed Agents, look in the archive of the new release, the one being left. Its `CHANGELOG.md` lists extra work to go back from each release. Add that work to the preparation steps that both rollback methods share, so it applies whether the old release is redeployed or the database backup is restored.

Settings added since the upgrade need a separate lookup. The documentation in the same new archive gives each one's rollback steps. Some, such as TLS for the egress gateway, must be undone while the new release still runs. Keep a record of everything that is undone.